**A blind spot in the scaffold's `latency_s`**

`latency_s`, as filled in by the eval runner scaffold used for hill-climbing on a Claude-powered app, does not count two things: time spent waiting between retries and attempts that failed. The field therefore says nothing about what retries add to a task. When retries may be part of the slow tail, meaning the slowest tasks in the run, record retry waits and failed attempts separately alongside it.